Routine conversations handled by AI, with human customer service roles shifting toward higher-leverage skills that are uniquely human: this is the future described in Anthropic's case study as one Claude customer's goal. The same company acknowledges that technology advances rapidly while organizations adopt it over time, so the change needs careful and thoughtful implementation. That company is ASAPP, maker of the GenerativeAgent customer service product.